Amira manages software for a design agency whose Macs get their Claude Desktop on third-party (3P) settings from the Enterprise Admin Console. Every key that disables connections to Anthropic is set, and she knows about the regular configuration download. Even so, she sees extra small requests to `api.anthropic.com` every few minutes, and only while people are working in the app.

The setting to look at is the organization's **Report desktop usage to this organization** switch. While it is on, an app configured from the console sends usage analytics counts to `api.anthropic.com` every few minutes during use. Keys such as `disableNonessentialTelemetry` being set doesn't prevent this.

If Amira wants these counts to stop, the switch is what to turn off, since they are sent while it is on. The app will still contact the same host at launch and at each configuration check.